**An annotated commit message for an unverified Claude API speed-up**

A developer maintains a product-description generator that calls the Claude API. The project has no eval, meaning no test that shows whether answer quality held after a change. She decides to ship a latency change anyway and writes this commit message:

```
Shorten product-description outputs (quality not checked)

No eval exists for this project.
Compared old and new outputs side by side on a sample of real inputs.
Timing points toward a shorter wait; reported as a direction, not a win.
Follow-up: run /claude-api build-eval, then re-measure.
```

**The subject line.** Shipping an unchecked change is her decision to make. The "quality not checked" label belongs on the diff, on the report and in the commit message, so that anyone who meets the change later sees its status.

**The comparison line.** Laying old and new outputs next to each other on real inputs is a cheap check for a project without an eval. It does not remove the label.

**The timing line.** The message says "direction" because a side-by-side comparison cannot support a win. It also quotes no estimated saving, since seconds count as a gain only when they were measured.

**The follow-up line.** `/claude-api build-eval` builds the missing eval, which the change needs before it can be called a win. She did not need it to get this far: the latency profile, the options and the proposed diff were all prepared without one.

One decision came before the commit. Her options were ordered with those least likely to change the answers at the top, and the ones most in need of a quality check were flagged. That order ranks risk and certifies nothing, because even the top entry is not safe unchecked.